A freelance writer is preparing a roundup of sales tools that connect to Claude. For each product she includes a line on the outside checks that the vendor reports, and she wants the names and numbers exactly right.

For Lusha, a business contacts database and sales intelligence platform with a plugin in the Claude marketplace, the details are in its listing. According to that listing, Lusha is independently audited for SOC 2 Type II, ISO 27001, ISO 27701 and ISO 42001. The listing also says that Lusha is GDPR certified and CCPA validated.

The wording differs by item, and the writer keeps it intact: "independently audited" for SOC 2 Type II and the three ISO standards, "certified" for GDPR and "validated" for CCPA. She attributes all of these statements to Lusha.